`uv build` creates a distributable version of the Anthropic SDK for Python from source, and `python -m build` is the alternative command for the same job. Building the anthropic-sdk-python package creates two files in the `dist/` directory. One is a `.tar.gz` containing source files, and the other is a `.whl`, the wheel file, which can be used to install the package efficiently.

```sh
$ uv build
# or
$ python -m build

$ pip install ./path-to-wheel-file.whl
```